A network timeout, a connection problem or an exception from an API call can occur whenever a Kotlin program talks to a Model Context Protocol (MCP) server and to Claude. The recommended response is to handle timeouts and connection issues gracefully, put `try-catch` around tool and API calls that may throw, tell the user plainly what went wrong, and let Kotlin's type system represent error cases explicitly. These four points are among the error-handling best practices for an MCP Kotlin client.